Conversational invocation is the most flexible way to use Claude Code subagents, according to Anthropic: the user simply asks Claude in conversation. One example prompt is "Use a subagent to explore how authentication works in this codebase". A subagent is an isolated Claude instance with its own context window. The method works across all Claude Code interfaces, namely the terminal, VS Code, JetBrains, the web and desktop applications.